The channel-name prefix in Claude Tag on-call, which has Claude auto-join matching public Slack channels on the Team and Enterprise plans, follows a fixed format. It matches channel names literally, so wildcards aren't accepted. The allowed characters are lowercase letters, numbers, hyphens, periods, and underscores. A prefix runs 3 to 79 characters and starts with a letter or number. The prefix `incident-` meets all of these rules.